On her first day at a crossword-puzzle app, a new hire reads the onboarding notes and finds one vague line: "the house style guide is stored at Anthropic and reused in every clue-checking request." She wants to rewrite it with the actual address and the terms that apply there.

The feature behind that line is the Files API on Claude Platform. It accepts an upload once, returns a `file_id`, and lets later Messages API requests refer to that ID instead of resending the content. Its data handling terms apply to one endpoint, `/v1/files`, which carries two statuses. For zero data retention (ZDR) the status is "Not eligible", and for HIPAA it is also "Not eligible".

Her corrected note gives the endpoint, both statuses, and the retention rule: the style guide stays stored until someone explicitly deletes it or it reaches its configured expiration.